**QA here: what should an unmodified "Log in with Claude" button measure in dev tools?**

For the Claude Platform OAuth buttons (beta; changes are possible and production use might not be suitable), the default measurements assume 14-pixel button text on a page whose root font size is 16 pixels. Under those conditions you should see:

- Height: 40 pixels
- Padding: 8 pixels above and below, 12 pixels at the sides
- Corner radius: 8 pixels
- Border: 1 pixel
- Logo: 20 by 20 pixels
- Gap between logo and words: 10 pixels
- Text: 14 pixels, weight 500, in the system's sans-serif font

If the button's font size differs, every size except the border and the focus outline scales with it. The Linked billing button has the same design.